Six working runs plus four idle ones leave no room for another dynamic workflow run in a Claude Managed Agents (beta) session, because the default allows 10 open at once and includes idle runs. An eleventh start is refused. The agent sees an error on its tool call and no run comes into being. Runs that have already ended don't matter here, as a session may have any number over its life. The client learns of the refusal from a `workflow_run.error` with `workflow_run_id: null` and `error.type: "max_workflow_runs_error"`.